An open-source author, Lukas, ships his Claude Code plugin with both `bun.lock` and `package-lock.json`, assuming that people without Bun will fall back to npm. Those users still end up without the plugin's packages.

No fallback exists. Claude Code picks the first matching lockfile, and `bun.lock` comes before the npm ones. It then runs that lockfile's package manager from the user's PATH and doesn't try the other lockfile if that package manager is missing. An npm lockfile reaches the most users, so Lukas should keep that one and drop `bun.lock`.

Distribution affects which npm lockfile he picks. If he distributes the plugin through an npm source, he should use `npm-shrinkwrap.json`, because npm excludes `package-lock.json` from published packages, and the install runs only when a supported lockfile is in the plugin root.